**Is there a way to see how Claude got to a particular ticket label?**

Set `thinking: {"type": "adaptive", "display": "summarized"}` in your Claude API request. The response's `thinking` blocks, which are content blocks separate from the `text` answer, then carry a summary of how Claude reached the classification. With the Anthropic Python SDK and Claude Haiku 5.5:

```python
import anthropic

client = anthropic.Anthropic()

def classify(classification_prompt):
    message = client.messages.create(
        model="claude-haiku-5-5",
        max_tokens=2048,
        thinking={"type": "adaptive", "display": "summarized"},
        messages=[{"role": "user", "content": classification_prompt}],
    )
    return [block for block in message.content if block.type == "thinking"]
```

The returned list may be empty, because Claude can skip thinking on a simple ticket.